The last item in the debugging checklist of the `sql-queries` skill, part of Anthropic's Data Analyst plugin, concerns GROUP BY errors. It tells Claude that all non-aggregated columns must be in the GROUP BY clause, with the exception that BigQuery allows grouping by alias. The skill's summary query illustrates the main rule, since `plan_type` is its only non-aggregated column and appears in GROUP BY:

```sql
SELECT
    plan_type,
    COUNT(*) as user_count,
    AVG(session_count) as avg_sessions,
    SUM(total_revenue) as total_revenue
FROM user_metrics
GROUP BY plan_type
```